**Q: Am I right that a dash in the fiat gap column of my TRES recon dashboard just means the asset has a zero price? And how are other odd rows treated?**

You are right. Under the edge-case rules of the `tres-recon-gaps` skill in the TRES Finance plugin for Claude Code, a row with `unitPrice = 0` shows "—" for the fiat gap while the token gap still displays. A negative `historicalBalance` (the on-chain side of the comparison) is displayed as-is and flagged visually if it is extreme. When a filter on specific assets leaves zero rows, the skill has Claude inform the user with "No gaps found for [assets] on [date]".